Turning off all beta features at once, including the Chat tab, was possible on third-party (3P) deployments of Claude Desktop from v1.13576.0 (2026-06-16) by setting one managed configuration key to false. Control moved to individual features in v1.14271.0 (2026-06-18), through `chatTabEnabled` and `chatAdvancedFileAnalysisEnabled`, and the Setup window's Beta label became purely informational. The single switch that these per-feature keys replaced, deprecated in that release, was `betaFeaturesEnabled`.